To test a weather-alert rewriter offline, its developer wrote a function that receives each request and returns a fixed reply, then plugged it into the HTTP client as a fake transport. Moving to the `anthropic` Python SDK 1.x, he wonders whether he needs the pytest plugin setup that colleagues added for `respx`.

He does not. `respx` patches `httpx`, so it needs `httpx2.alias_httpx()` to see SDK 1.x traffic, which travels over `httpx2`. A transport-level fake is handed to the client directly and only needs its imports switched from `httpx` to `httpx2`:

```python
import httpx2
from anthropic import Anthropic

def handler(request: httpx2.Request) -> httpx2.Response:
    ...

client = Anthropic(
    http_client=httpx2.Client(transport=httpx2.MockTransport(handler)),
)
```

The swap itself is required: a client from the old `httpx` passed as `http_client=` raises `TypeError` at construction.